A product manager is halfway through reviewing a long spec and keeps losing track of which passages he has already ruled on and where each piece of feedback applies. In a review page built from the document-critique template of the playground plugin, found in Anthropic's claude-plugins-official GitHub repository, the left-hand document panel answers both questions. It displays the full document with line numbers and marks each line that has a suggestion with a colored left border. The color shows the suggestion's status: amber for pending, green for approved, and red with reduced opacity for rejected. An amber border therefore tells him a decision is still open. To find the passage behind a piece of feedback, he clicks its suggestion card in the right-hand panel, and the document scrolls to the relevant line.